**Q: I'm guessing Greptile switched to the Claude Agent SDK because it lacked good tools for digging through code. Was that the gap?**

No, the tools already existed. Before adopting the Claude Agent SDK, Greptile had built specialized utilities for its AI code reviewer's investigative work, including ones for grabbing codebase context, finding semantically similar functions and retrieving git history. According to Anthropic's case study, the weak point was the orchestration layer, the part that decides which tool runs when. It forced the tools into a rigid flowchart. Every step turned up new information, but the sequence was fixed in advance, so the system had no way to act on what it discovered.